**How long does a Claude Managed Agents transcript stick around? Coming from stateless API calls, I'm not used to thinking about it.**

A transcript persists until you delete it. Sessions in Claude Managed Agents (beta) are stateful resources, and the feature is not eligible for zero data retention (ZDR). One exception exists: self-hosted Managed Agents under Legacy ZDR. That term means running the whole Managed Agents service yourself, which is different from a self-hosted sandbox, where only the tool execution moves to your infrastructure. Choosing a self-hosted sandbox doesn't change how long conversation history is kept. If you want a transcript gone, you have to delete it.